**Why a Claude Code background session can't edit the main checkout**

A background session in Claude Code may find `Edit` and `Write` blocked for files under its current directory in the main checkout. The block lasts until the session calls `EnterWorktree`, the tool for entering a git worktree. Sessions sent to the background with `/background` or the `←` key are not held to this and change files in place regardless of configuration. The blocking comes from `"worktree"`, the default value of the `worktree.bgIsolation` setting.